**Putting an enablement lead in charge of shared tools**

Rafael runs internal tooling at a software company. He has built skills that the sales team should all have, but he sends them to the Owner to add, and a colleague keeps asking him which apps are connected to Claude.

On a Claude Enterprise plan, the Libraries admin permission in a custom role covers both people. View shows organization plugins and skills, marketplaces, publish requests, and connectors. Manage allows adding, editing, and removing organization-shared skills, plugins, and connectors. Manage also includes directory management, which means submitting and managing directory listings, so Rafael receives that ability too.

The Owner sets Libraries to "Can manage" for Rafael's group and "Can view" for the colleague's group on each role's Permissions tab. Both members need their role set to "Custom."